CMEK is opt-in: no organization is required to use customer-managed encryption keys, the feature through which Anthropic encrypts certain data at rest with a key from the customer's AWS KMS, Google Cloud KMS, or Azure Key Vault. To have it turned on, an eligible organization contacts its Anthropic account team. The person who then sets it up needs a specific role, such as Organization Admin on Claude Platform.